A parish historian keeps forty years of meeting minutes in old Word files from before the .docx format, plus a membership ledger in Excel. Her routine was to resave each document in a newer format and paste spreadsheet cells into the chat by hand, because Claude Desktop turned the workbooks away.

An update removes both chores. Claude Desktop v1.37937.0, released on 2026-08-25, added support for legacy Word .doc files, which from that version open the same way as .docx files. The same release began accepting Excel spreadsheets in both the .xlsx and .xls formats, which had been refused until then. A workbook attaches as text. On v1.37937.0 or later, she can attach the original .doc minutes and the ledger directly, with no conversion step first.